**Questions and answers on the strategic block of /demand-intake**

These answers describe the strategic block, the additional questions for material demands in the `/demand-intake` skill of the litigation-legal plugin in Anthropic's claude-for-legal repository.

*Will Claude simply accept the tone a lawyer picked?*
Not without comment if it looks mismatched. The skill instructs Claude to explore the trade-off whenever the chosen tone appears stronger or weaker than the facts warrant. Its stated view is that aggression burns the relationship, and that a sender who hopes to keep doing business while needing to protect its legal position is usually best served by `measured`.

*Which rule on settlement communications is considered?*
That depends on the forum. Claude is told to research the applicable protections, meaning FRE 408 in federal court or the state equivalent otherwise, and to determine whether the letter is a settlement communication deserving protection or an assertion of rights that should not have it.

*What risks to the sender does the intake raise?*
The downside-tolerance question lists four: damage to reputation should the matter go public, precedent that could carry over to other matters, regulatory or disclosure implications (whether the dispute becomes a 10-Q item, for instance), and the possibility that sending the demand without tendering it to the insurer waives coverage.

*What if none of these questions gets answered?*
A user may skip the block, and the demand-draft skill respects that. Its pre-draft gate still runs, and parts of the draft that needed strategic input are flagged `[SME VERIFY: leverage/tone/privilege not captured in intake]`. Before drafting, `/demand-draft` offers a second chance to complete the block.